**Claude Code's Client ID Metadata Document and redirect matching**

Claude Code's Client ID Metadata Document, located at `https://claude.ai/oauth/claude-code-client-metadata`, declares two redirect URIs:

```text
http://localhost/callback
http://127.0.0.1/callback
```

An authorization server for a remote MCP server should match each of them while ignoring the port component. For the IP-literal form, `127.0.0.1`, RFC 8252 section 7.3 makes that mandatory. For `localhost`, the same port-agnostic match is needed for Claude Code to work, although section 8.3 of that RFC discourages `localhost`.